**Worked example: a TypeScript migration with Claude Code's `/batch` and `/autofix-pr`**

Priya has a git repository whose `src/` folder is written in JavaScript. In Claude Code she types:

```
/batch migrate src/ from JavaScript to TypeScript
```

`/batch <instruction>` is a bundled skill, meaning a prompt handed to Claude, that orchestrates large-scale changes in parallel. It first researches the codebase, then decomposes the migration into between 5 and 30 independent units and shows Priya a plan. When she approves it, `/batch` spawns one background subagent for each unit, each in an isolated worktree. Every subagent implements its unit and runs tests, then either opens a PR or reports what happened.

Her git repository satisfies the skill's prerequisite. Without one, she would need a `WorktreeCreate` hook that creates the worktrees, along with Claude Code v2.1.281 or later.

One of the resulting PRs fails CI. Priya checks out that PR's branch first, because `/autofix-pr` finds the open PR from the checked-out branch with `gh pr view`. Then she runs:

```
/autofix-pr only fix lint and type errors
```

The command spawns a cloud session that watches the PR and pushes fixes when CI fails or reviewers leave comments. It requires the `gh` CLI and access to cloud sessions, and Priya has both.

The text after the command name is the optional prompt. Had she left it out, the cloud session would have been told to fix every CI failure and review comment. Her prompt replaces that default with narrower instructions. To watch another PR from the migration, she checks out its branch before running `/autofix-pr` again.